A mismatch between the listed owner and the team that really responds is something the On-Call Kit from Anthropic flags as a conflict in its routing tree. In the invented web-shop run, `@risk-eng` was the group answering decline spikes in threads, although CODEOWNERS pointed to `@payments-core`. That routing tree arrived together with drafted references for each failure class and a `lessons.md` file seeded from the mined incidents. All of these are outputs of the kit's Mine step, Phase 1.